One teammate on a coffee-subscription app clicks through web forms, another prefers API calls, and they worry about ending up with two different descriptions of their Idira setup on Claude Platform.

One set of values serves both. In Claude Workload Identity Federation, the federation issuer for Idira Secure Workload Access (SWA) registers the trust domain's issuer URL in `discovery` mode, and the same values work in the Claude Console wizard or in a request to the Admin API:

```json
{
  "name": "swa-prod",
  "issuer_url": "https://acme.secretsmgr.cyberark.cloud/api/swa/trust-domains/prod.example.com",
  "jwks": { "type": "discovery" }
}
```

The team replaces `issuer_url` with its own SWA trust domain's issuer URL, where `acme` is the tenant subdomain and `prod.example.com` is the trust domain name. The URL has no `/.well-known/openid-configuration` ending; that part is removed from the `oidc_discovery_url` that Idira reports.